**Worked example: a ticket about "unexpected charges"**

Suppose an insurance support ticket mentions "unexpected charges". Two of the ten categories in the Claude Cookbook guide "Classification with Claude" are plausible: Billing Inquiries and Billing Disputes. This example traces the ticket through `rag_chain_of_thought_classify`, a Python function that calls Claude Haiku 5.5 through the Anthropic SDK.

First, similar training tickets are retrieved and used as few-shot examples, meaning solved cases shown in the prompt. Past tickets from both billing categories show Claude how similar language was labeled, which clarifies the subtle difference. Each example has this shape:

```
<example><query>"ticket text"</query><label>category</label></example>
```

The prompt has three sections: `<categories>` for the definitions, `<ticket>` for the new ticket and `<examples>` for the retrieved cases. The plain retrieval version, `rag_classify`, closes with "Respond with just the label of the category between category tags." The chain-of-thought version instead tells Claude to think step-by-step in scratchpad tags first, weigh all the information provided and build a concrete argument, then reply as follows:

```
<response>
<scratchpad>Your thoughts and analysis go here</scratchpad>
<category>The category label you chose goes here</category>
</response>
```

Both versions send the finished `prompt` string and parse the reply identically, with `client` being an `anthropic.Anthropic` instance:

```python
MODEL = "claude-haiku-5-5"
response = client.messages.create(
    messages=[{"role": "user", "content": prompt}],
    stop_sequences=["</category>"],
    max_tokens=4096,
    model=MODEL,
)
text = "".join(b.text for b in response.content if b.type == "text")
label = text.split("<category>")[-1].strip()
```

Generation halts at `</category>`, so the closing tag is trimmed. Only blocks whose type is `text` are joined. Splitting on `<category>` and taking the final piece discards the scratchpad, so if Claude chose Billing Disputes, `label` holds exactly that string.